**I want to add my own toolbar button inside the ONLYOFFICE Docs editors. I figured `apps-plugin-sdk` from the ONLYOFFICE Developer Tools plugin is the skill for that, since it has "plugin" in the name.**

A different skill fits that task: `doceditor-plugins`. It offers guidance for plugins that run inside the ONLYOFFICE Docs editors, with v10.0.0 as the stated version. These plugins are HTML/JS add-ons built from a `config.json`, an `index.html` and `window.Asc.plugin`, and they add elements such as a toolbar button or a side panel. The `apps-plugin-sdk` skill serves another kind of plugin, the ones made with the Plugins SDK for ONLYOFFICE Apps (formerly DocSpace). Both skills belong to the ONLYOFFICE Developer Tools plugin for Claude.